Twenty-one tools, every one of them named with the prefix `xweather_get_`, appear on a single plugin page in the Claude marketplace on claude.com. Listed alphabetically, they run from `xweather_get_aggregated_daily_weather_summaries` at the top to `xweather_get_weather_conditions` at the bottom. They belong to the Vaisala Xweather plugin, which gives access to real-time, forecast and historical weather.